The word "retry" appears at both ends of the preserved-thinking severity scale. Preserved thinking is how the Claude API, on models like Claude Fable 5.2, verifies that the conversation before a `thinking` block is what produced it. A plain retry leaves that prefix intact, as do regenerating, rewinding, branching, restoring a checkpoint and resubmitting an edited latest turn; these are Tier 0 and stay out of the report. A strip-and-retry that goes unrecorded has no workaround and must stop. It is Tier 4, alongside a missing predecessor.